Every notification that reaches a public library's endpoint sets off its interlibrary-loan agent's worker, including notifications that have nothing to do with a run starting.

A Python webhook handler for a Claude Managed Agents self-hosted worker solves this by checking `event.data.type`. Only `"session.status_run_started"` should trigger a drain of the environment's work queue. Any other type gets `{"status": "ignored"}`. A match schedules the drain in the background and gets `{"status": "accepted"}`:

```python
async def handle(raw: bytes, headers: dict[str, str]) -> dict:
    event = client.beta.webhooks.unwrap(raw.decode(), headers=headers)
    if event.data.type != "session.status_run_started":
        return {"status": "ignored"}
    asyncio.create_task(drain())
    return {"status": "accepted"}
```

Here `client` is an `anthropic.AsyncAnthropic` instance, and `drain()` is the coroutine that claims queued items and passes them to `handle_item()`. If the library's web framework might garbage-collect the task, the code should keep a reference to the object that `asyncio.create_task` returns.